Each common catalog task in DataHub has its own slash command in Claude's DataHub Skills plugin, five in total. To answer a question about data or search the catalog, the command is `/catalog-search`. Assertions, incidents and subscriptions are managed with `/catalog-quality`. Dependency tracing, lineage exploration and impact analysis go through `/catalog-lineage`. Changes to descriptions, tags, glossary terms or ownership are made with `/catalog-enrich`, and connection setup is done with `/catalog-setup`.